A hook that tries to rewrite a skill's load-time shell command through `updatedInput` ends up blocking it in Claude Code. The same happens when it answers `"ask"` or `"defer"` for `permissionDecision`: all three are treated as `"deny"`. Answering `"allow"`, or exiting 0 with no decision, doesn't guarantee execution either, because another hook can still stop the command. These rules belong to the `PreSkillShellCommand` event (v2.1.332 or later), which can block injected commands but neither approve nor change them.